**Promoting and demoting shared space administrators in Zoom Team Chat**

Turning shared space members into administrators, or administrators into ordinary members, happens on one Zoom Team Chat API path, and the HTTP method sets the direction. POST promotes and DELETE demotes, with `{spaceId}` identifying the space.

```
POST   /chat/spaces/{spaceId}/admins
DELETE /chat/spaces/{spaceId}/admins
```

In the Zoom plugin's Team Chat reference, the promotion call is `promoteSpaceMembers` and the demotion call is `demoteSpaceAdmins`.